Auto mode is the default setting in Claude Code, according to Anthropic's article "Running auto mode in production" of August 7, 2026. It changes how an agent's commands get permission to run. Rather than asking the user to approve every command the agent wants to execute, Claude Code has a classifier evaluate each action, and the classifier blocks the actions that look potentially harmful.